# One C# file, read top to bottom: a tip calculator for Claude

This passage walks through a program that uses the tool runner, a beta helper in the Claude C# SDK that runs tools when Claude calls them and manages the conversation.

```csharp
using System.Text.Json;
using Anthropic;
using Anthropic.Helpers.Beta;
using Anthropic.Models.Beta.Messages;
using MessageCreateParams = Anthropic.Models.Beta.Messages.MessageCreateParams;
using InputSchema = Anthropic.Models.Beta.Messages.InputSchema;
using Model = Anthropic.Models.Messages.Model;

var client = new AnthropicClient();

var tipTool = new BetaRunnableTool
{
    Name = "calculate_tip",
    Definition = new BetaTool
    {
        Name = "calculate_tip",
        Description = "Calculate a tip from a bill and a percentage.",
        InputSchema = new InputSchema
        {
            Properties = new Dictionary<string, JsonElement>
            {
                ["bill"] = JsonSerializer.SerializeToElement(new { type = "number" }),
                ["percent"] = JsonSerializer.SerializeToElement(new { type = "number" }),
            },
            Required = ["bill", "percent"],
        },
    },
    Run = (toolUse, _) =>
    {
        var bill = toolUse.Input["bill"].GetDouble();
        var percent = toolUse.Input["percent"].GetDouble();
        return Task.FromResult<BetaToolResultBlockParamContent>($"{bill * percent / 100}");
    },
};

var runner = client.Beta.Messages.ToolRunner(
    new MessageCreateParams
    {
        Model = Model.ClaudeOpus5_6,
        MaxTokens = 1024,
        Messages = [new BetaUserMessageParam { Content = "What's an 18% tip on 64?" }],
    },
    [tipTool]
);

await foreach (var message in runner)
{
    Console.WriteLine(message);
}
```

**The header.** Four namespaces come in first, followed by three aliases. Two aliases, `MessageCreateParams` and `InputSchema`, point into `Anthropic.Models.Beta.Messages`. The third, `Model`, points to `Anthropic.Models.Messages.Model`, a path with no `Beta` segment.

**The tool.** A `BetaRunnableTool` holds three things: its `Name`, a `Definition` of type `BetaTool` (name, description and input schema), and the `Run` delegate that executes when Claude calls the tool.

**The schema.** You spell it out yourself. Each entry of the `Properties` dictionary maps a parameter name to a `JsonElement`, and `Required` lists the names that must be present.

**The delegate.** Arguments arrive in `toolUse.Input`, indexed by name. Numbers are read with `GetDouble()` and strings with `GetString()`. The tip goes back as text inside `Task.FromResult<BetaToolResultBlockParamContent>(...)`.

**The runner.** `ToolRunner` takes the message parameters first and the tool list as its own second argument. The `await foreach` loop then delivers the runner's messages one at a time.